**`denyRead: ['~']` on Windows in Anthropic Sandbox Runtime**

`denyRead: ['~']` makes the whole Windows user profile unreadable to one session of Anthropic Sandbox Runtime (srt), whose Windows support is alpha. It applies on top of the profile read grant, the recorded permission through which sandboxed commands read parts of the profile. The effect ends with the session, so the next session started without the entry reads the profile again. In JSON form, inside the `filesystem` block, the entry is:

```json
{
  "filesystem": {
    "denyRead": ["~"]
  }
}
```